**Three downloads, one file on disk**

A ski resort's operations tool fetches the snow reports that an agent writes on a self-hosted Claude Managed Agents server. Its log shows three downloads from a session, yet the folder holds a single report, because all three were saved as `file.filename` and each replaced the one before.

Output file names can repeat within a session's file list, so the file ID is the name to save under. With the Files API (in preview on self-hosted servers) and the Python SDK:

```python
client = Anthropic()
session_id = os.environ["SESSION_ID"]
betas = ["managed-agents-2026-04-01", "self-hosted-files-2026-12-09"]

for file in client.beta.files.list(scope_id=session_id, betas=betas):
    if file.downloadable:
        with client.beta.files.with_streaming_response.download(
            file.id, betas=betas
        ) as content:
            content.stream_to_file(file.id)
        print(f"Saved {file.filename} as {file.id}")
```

The printed line records which original name belongs to which ID. The `file.downloadable` check skips the tool's own uploads, which appear in the list but can't be downloaded.